**Handling values that go into runner manifests and commands**

Any value placed into a Kubernetes manifest or a command while starting a self-hosted Claude Code runner needs its shape checked. A failure should produce a message with fixed text, and it should remain retryable. These duties belong to the `spawn-runner` hook, which your orchestrator uses to launch on-demand runners, and they are part of setting up runners for the self-hosted Agent Proxy, currently in public beta.